**Q: Message batches exist in my Anthropic Python SDK install, but I can't delete one. Why?**

Your version probably falls between the two releases that matter. The Anthropic Python SDK added the Message Batches API in version 0.36.0 on 2024-10-08, but the endpoint for deleting a message batch came about three months later, in version 0.43.0 on 2025-01-14. Releases from 0.36.0 through 0.42.0 include message batches without the delete endpoint. Check the installed version, and if it is in that range, upgrade to 0.43.0 or later to get batch deletion. Anything older than 0.36.0 predates the Message Batches API altogether.